At a property management firm, a developer tries to update the host list on a token that Claude uses for the maintenance ticket system. The token is an ordinary `bearer` credential, yet the update is refused. Its setup in claude.ai restricts it to certain HTTP methods.

That restriction is the cause. With the Claude Tag API (beta, available to Claude Enterprise organizations only), a credential in a Bundle is read-only when it has a setting that the API doesn't have. A limit on HTTP methods is one such setting, and so are another port and extra JWT claims. The type doesn't exempt it: `bearer` is one of the four types that the API can add, but `read_only` is still `true`.

An update or delete returns `400` with `credential_read_only`, so the host change has to be made in claude.ai.